A research assistant at a biotech firm asked for more room to spend after hitting a cap, and the administrator, Ian Chowdhury, sketched a two-step plan: raise that person's limit first, then mark the request as handled. The Claude API's Approve Spend Limit Increase Request endpoint does both in one call. A `POST` to `/v1/organizations/spend_limit_increase_requests/{spend_limit_increase_request_id}/approve` writes a per-user spend limit at the `amount` in the body for the member who asked, and it moves the pending request to the `approved` status.

With `{"amount": "50000", "period": "monthly"}` in an organization billed in USD, the assistant ends up with a personal monthly limit of $500.00. Ian does not need a separate step to write the limit.